**I never turned on `updateViaUpdatesHost`, yet Claude Desktop on our MDM-managed laptops checks releases.claude.com for updates. I assume the key is pointless for us, then?**

It still matters, so turn it on. What you are seeing comes from your bootstrap settings. When an MDM (device management) profile sets `bootstrapUrl` to a `config.claude.com` URL and leaves `bootstrapEnabled` on, Claude Desktop reads the update feed from `releases.claude.com` whatever `updateViaUpdatesHost` says.

Older versions of the app behave differently: they read the feed from `releases.claude.com` only when `updateViaUpdatesHost` is on. Setting the key to `true` covers those devices too. It is a boolean managed-configuration key, `false` by default, available since version 1.26832.0. The installer downloads from `downloads.claude.ai`, so that host has to stay open.